**Q: I keep typing the same pre-commit routine into Claude Code: run tests, run lint, then commit. Do I have to hand-write something to turn that into a command?**

No, you can have Claude Code build it for you. Ask for a skill in plain language, giving it a name and describing what it should do:

```
make me a /ship skill that runs tests and lint before commit
```

Here `/ship` is the name of the skill you're asking for, and the rest of the sentence describes its job. Before building one, you can also type `/plugin` to browse plugins, which are how skills get bundled and shared, in case someone has already made what you need. Skills are documented at code.claude.com/docs/en/skills.